**Readiness checklist: before the first Linked billing test**

Tick each item before anyone tries to link an organization. Linked billing is the Claude Platform OAuth feature through which customers pay for a product's Claude usage from their own Claude organization. It has three prerequisites, two on the developer's side and one on the customer's, and a pre-launch app adds a fourth item.

- [ ] **An OAuth app exists.** The app is the product's registration with Anthropic, and it supplies the product's client ID. Check its name and logo, along with what it asks for, because customers see those on Claude's approval page at `auth.claude.com`.
- [ ] **An identity provider issues tokens to the back end.** The back end can use such a token, by way of Workload Identity Federation, to authenticate its requests to `auth.claude.com`. The choice of vendor is open, since every OpenID Connect issuer works.
- [ ] **The test customer's Claude organization pays Anthropic directly.** Linked billing requires this of the customer.
- [ ] **The customer's approver is a test user of the app.** An app that is not live yet can be linked by its test users and nobody else.

With all four ticked, link and bill the test customer, and afterward test and publish the app.

One more entry belongs in the project's risk log. Claude Platform OAuth is prerelease software, classed as a Beta Service and provided under your agreement with Anthropic (the Commercial Terms of Service, for example) and the Service Specific Terms. Endpoints, parameters, and behavior may shift while the beta runs, and the service might not be suitable for production use.